**Verifying that a runner can't obtain metadata credentials**

A reply from a metadata address doesn't settle whether a cloud control is working, since an address can respond under such a control. For self-hosted Claude Code runners behind the self-hosted Agent Proxy, in public beta, follow your cloud's documented steps for requesting credentials and confirm that the request yields neither credentials nor a token. This test complements the egress check script, which probes example metadata addresses.